Two engineers at a publishing company disagree about what they have built. Their program calls a language model three times in a fixed order: summarize, tag, file. One says it is autonomous because AI is involved; the other says their code makes every decision.

The distinction drawn in Anthropic's guide "Building Effective AI Agents" settles it. In a traditional workflow, the guide says, predefined code paths orchestrate AI interactions. An agent, by contrast, maintains dynamic control over its decision-making process and adapts based on environmental feedback and intermediate results. By that test their program is a workflow, because the order of the three calls was fixed in code beforehand. It would match the guide's description of an agent if the model itself controlled the decisions and changed course according to what each intermediate result showed.